**Worked example: a slow, expensive Claude API feature**

A developer asks a coding assistant why a summarization feature built on the Claude API costs more and responds more slowly than the team would like. The assistant starts with the live documentation.

The Claude Platform docs MCP server is connected, so the assistant uses it, as the recommended route. It has `search_docs` and `get_doc` to work with, and the server also offers `get_navigation` and `get_api_endpoint`.

To set a cost baseline, the assistant reads `https://platform.claude.com/docs/en/about-claude/pricing.md`, where the current input and output prices are stated per million tokens.

Next it looks for savings at `https://platform.claude.com/docs/en/about-claude/models/optimizing-for-cost-and-intelligence.md`. This cost optimization page contains measured cost levers, including what caching and batching save, and cost-per-task comparisons by effort and by model. Budget controls and multi-model guidance are there as well. Since speed is half of the complaint, the assistant also notes the page's explanation of telling the model that time matters and showing it how much time has elapsed.

The speed question has a dedicated page, `https://platform.claude.com/docs/en/test-and-evaluate/strengthen-guardrails/reduce-latency.md`. From it the assistant takes both the list of ways to lower latency and the described method for measuring latency.

Before proposing any platform feature as the fix, the assistant checks the Features Overview at `https://platform.claude.com/docs/en/build-with-claude/overview.md`. That page says what each Claude Platform feature is for and where it can be used.